**/add-dir and files outside working folders in Claude Code**

The `/add-dir` command in Claude Code adds a folder, and you must use it first to send a file from outside your home or temporary folder to a connected app with file transfers with connectors (beta). Claude Code also asks before it sends any file from outside your working folders. It asks even in Auto mode or when the tool is set to Always allow, unless you bypass permissions.